Every Friday, Darnell messages coworkers to ask whether their newly uploaded Claude add-ons showed any banner, then copies the replies into a spreadsheet. He is an admin at a retail chain on an Enterprise plan, and the routine costs him an hour.

The information is already available to him. Skill and plugin scanning, the automatic check of third-party skills and plugins for malicious content, gives each scanned item a result of pass, warn, or fail. Admins can view that result per item by going to Organization settings > Plugins & skills (claude.ai/admin-settings/skills) and opening either the "Inventory" tab or the "Requests" tab. Darnell can read the outcomes there directly and stop collecting secondhand reports from the people who did the uploading.